"Google has enrolled the project, so can we send traffic now?" asks the lead at a podcast show-notes company that serves Claude to audio studios. The Anthropic account team confirmed the enrollment a minute ago, and a test script is ready to run.

Three steps remain for Enterprise Frontier Safeguards (EFS), the beta feature (Preview on Google Cloud) that stores retained prompts and responses in a bucket in the company's own project. On Claude Models on Google Cloud (Google managed), they come only after the account team's confirmation:

1. Turn on the `aiplatform.googleapis.com` service in the project that calls Claude.
2. Enable each model the product will use in Model Garden.
3. Wait 15 minutes before sending any requests.

The show-notes team enables the service and its models, then schedules the test for a quarter of an hour later.